**Decision guide: break or keep streaming? Exit rules for a Claude Managed Agents loop in Java**

Every event that a Claude Managed Agents session streams to a Java client raises the same question: is the work over, or is more coming? The Anthropic Java SDK identifies an event's kind with an `is...()` check, such as `isSessionStatusIdle()`, and exposes its contents with the matching accessor, such as `asSessionStatusIdle()`. Four situations decide whether the loop ends.

- **Idle with the stop reason `requires_action`: keep streaming.** The session is waiting on your code. A tool call pauses for your decision when its permission policy is `always_ask`, or when the policy is `auto` and no determination was made, and the session then waits for the client to send a tool confirmation event.
- **Idle with any other stop reason: break.**
- **Session error (`isSessionError()`): keep streaming.** Log the error and continue, since work can stay open after it.
- **Session terminated (`isSessionStatusTerminated()`): break.**

Here are those rules in code, where `stream` is the session's open event stream:

```java
for (var event : stream) {
    if (event.isSessionStatusIdle()) {
        if (!event.asSessionStatusIdle().stopReason().isRequiresAction()) break;
    } else if (event.isSessionError()) {
        System.out.println("\n[Error]");
    } else if (event.isSessionStatusTerminated()) {
        break;
    }
}
```

This fragment covers only the status branches. A full loop also handles `isAgentMessage()`, `isAgentToolUse()` and `isAgentMcpToolUse()`, reading them with `asAgentMessage()`, `asAgentToolUse()` and `asAgentMcpToolUse()`. The two tool-use branches are where paused calls get their answer. The idle branch does nothing for `requires_action` except let the loop run on.